**Q: I'm reviewing Zoom Video SDK signing code that subtracts 7200 seconds from the issued-at time. It looks like a bug to me, and I was going to set it to the current time. Am I right?**

It's deliberate, so leave it in. According to the Video SDK authorization reference in the partner-built Zoom plugin for Claude, Zoom requires that the JWT (JSON Web Token) satisfy `exp - iat >= 2 hours`, where `exp` is the expiration timestamp and `iat` is the issued-at timestamp. The reference also recommends tokens that expire 10 seconds after generation. Backdating `iat` by 2 hours lets such a token still meet the rule. With `iat` at the current time, the gap would be only 10 seconds.

```javascript
const iat = Math.floor(Date.now() / 1000) - 7200; // 2 hours in the past
const exp = Math.floor(Date.now() / 1000) + 10;   // 10 seconds from now
```